A local historian has scanned an old parish newsletter and wants its words as text she can search. The `pdf` skill in the research-agent demo of anthropics/claude-agent-sdk-demos handles scanned PDFs with OCR (optical character recognition), and it converts the PDF to images before reading anything. Two Python packages must be installed first, with `pip install pytesseract pdf2image`.

```python
import pytesseract
from pdf2image import convert_from_path

images = convert_from_path('scanned.pdf')

text = ""
for i, image in enumerate(images):
    text += f"Page {i+1}:\n"
    text += pytesseract.image_to_string(image)
    text += "\n\n"

print(text)
```

The work happens in two steps. `convert_from_path` from `pdf2image` turns `scanned.pdf` into page images, and `pytesseract.image_to_string(image)` reads the text from each image in turn. The loop labels every page with its number, so the historian can see which newsletter page each passage came from.